**`Client::from_env`, `Client::new`, `ClientBuilder`… which one am I supposed to pick in the Anthropic Rust SDK?**

It depends on how you supply the key and whether you need extra settings. In the beta Rust SDK for the Claude API, `Client::from_env()` plays the role that a zero-argument client plays elsewhere. `Client::new(key)` is for a key that you pass in yourself. `anthropic::ClientBuilder::from_env()` lets you add settings such as `.default_header(name, value)` before finishing with `.build()?`.

```rust
use anthropic::Client;

let client = Client::from_env()?;
let worker_client = client.clone();
```

Whichever route you choose, construct the client once. Other parts of the program should receive clones of that one client instead of building their own.